Someone who wants to chat with Anthropic's assistant can pick an entry point by device. In a web browser, the address to visit is claude.ai. On a Mac or Windows computer, the desktop download at claude.ai/download installs Claude Desktop. A person on an iOS or Android device can download the Claude mobile app and chat from there.